Regular expressions guessed from sample responses are all that hold together a parser at a furniture-configurator startup. The developer saved a few signed statements and blocks of hashes from Anthropic's tamper-evident record of access events, and worked out the layout by eye.

Those responses have published formats. The Access Transparency transparency log, read through the Compliance API, serves its tiles, entry bundles and checkpoints in wire formats defined by two C2SP specifications: C2SP tlog-tiles (https://c2sp.org/tlog-tiles) and C2SP signed note (https://c2sp.org/signed-note). Tiles are static, cacheable pieces holding hashes and entries, and a checkpoint is the signed statement that commits to every entry so far. Tooling built for tlog-tiles can replace her parser, with a thin wrapper that sends the `x-api-key` and `anthropic-version` headers. The log is in beta for eligible customers, and its endpoints and response shapes can change during the beta.